**Q: How do I know when the gap inventory is finished?**

In Anthropic's Claude Code Migration Kit, a list produced at the very start decides that. The gap is whatever the target language demands that the source language left implicit, such as ownership or nullability. The gap inventory prompt tells Claude to begin with a sweep that enumerates every site where the gap appears, "by grep and script, not judgment," and to write that list to a file with a count. The prompt calls this list the definition of done. The inventory is complete when every site on the list has a row in the table, and not before.